The outreach formats guide in the Common Room plugin's compose-outreach skill gives a short rule for email subject lines. A subject line should be 4-8 words long, specific and curiosity-inducing, and it should reference the hook directly, the hook being the particular thing about the prospect that prompted the email. The guide's own example is "Question about your [feature] usage", which names the prospect's use of a feature. Common Room's plugin is a partner-built entry in Anthropic's knowledge-work-plugins repository.